**Q: Can a single `headersHelper` script handle more than one MCP server in Claude Code, and how does OAuth find the right authorization server?**

One helper can serve multiple servers as of Claude Code 2.1.85. That release added two environment variables to MCP `headersHelper` scripts:

```
CLAUDE_CODE_MCP_SERVER_NAME
CLAUDE_CODE_MCP_SERVER_URL
```

The script can read the server's name and URL from them, so you don't need a separate helper per server.

On the OAuth side, the same release made MCP OAuth follow RFC 9728 Protected Resource Metadata discovery to find the authorization server.